As a feature, Claude Tag read-only mode falls under the Claude Tag API, which has beta status. The beta header for that API is:

```
experimental-claude-tag-2026-10-21
```

Access is limited to Claude Enterprise organizations. The mode itself is an organization setting that limits manual Claude Tag changes in claude.ai and Slack, so that scripts or Terraform calling the API remain the main source of Claude's settings.